**How to work through the Zoom plugin's Unreal Engine materials**

These steps are for a developer integrating the Zoom Meeting SDK into an Unreal Engine project with the `zoom-meeting-sdk-unreal` skill. The skill ships in the partner-built Zoom plugin for Claude, found in Anthropic's knowledge-work-plugins GitHub repository, and it targets projects that put Zoom meetings inside Unreal through C++ and Blueprint wrappers.

Read the documents in the order the skill gives them:

1. Open `unreal.md` first.
2. Move to `concepts/lifecycle-workflow.md` for the lifecycle workflow.
3. Read `concepts/architecture.md` for the architecture.
4. Study the join/start pattern in `examples/join-start-pattern.md`.
5. Review `scenarios/high-level-scenarios.md` for high-level scenarios.
6. Consult `references/unreal-reference-map.md`, the Unreal reference map.
7. Check `references/environment-variables.md` for environment variables.
8. Go through `references/versioning-and-compatibility.md` for versioning and compatibility.
9. Finish with `troubleshooting/common-issues.md`, which covers common issues.

One more file sits outside this numbered sequence. Under its "Operations" heading the skill links `RUNBOOK.md`, which it describes as a "5-minute preflight and debugging checklist." Use it as the short check for a Meeting SDK integration in Unreal Engine, either as a preflight pass or while debugging.

For material beyond the skill's own folder, the skill points to three places. Zoom's documentation is at https://developers.zoom.us/docs/meeting-sdk/unreal/. The API reference is at https://marketplacefront.zoom.us/sdk/meeting/unreal/MSDKUnrealSDKreferencedocs.html. A broader guide is the `SKILL.md` file one directory up, linked as `../SKILL.md`.